The pull request for a pet-adoption matching assistant is titled "cost fixes" and contains both a prompt rewrite and an effort cut. The eval shows a lower Claude bill and slightly worse matches, and the reviewers disagree about which half to revert.

The data can't settle it, because two things moved together. A Claude cost-reduction search uses one lever per round with a frozen arm: exactly one axis moves, and the rest of the configuration stays fixed. That is what makes a win or a regression attributable to a specific change.

The author splits the pull request. One round tests the effort cut with the prompt untouched, and a separate round tests the rewrite at a fixed effort. Cache health is re-verified after the effort change, since a lever change can silently invalidate a healthy prompt cache and look like model behavior.